To read the system prompt that a dynamic workflow wrote for one of its own agents in Claude Managed Agents (beta), open the thread's `agent` object. It holds the workflow-supplied `system`, `name` and `description`, alongside other fields reflecting what that agent runs with. You won't find `id`, `version` or `multiagent` on it. Agents defined by the workflow this way are called inline agents, and the object identifies them with `type: "inline"`.